**Our webhook handler hit a 404 fetching a user profile**

*Question:* We offer Enterprise Frontier Safeguards (EFS) to customers on Claude Platform. An event of type `user_profile.program_status_updated` arrived, we fetched the profile in `data.user_profile_id`, and got a 404. I thought profiles were permanent. Is this a bug?

*Answer:* Profiles aren't permanent, and a 404 on that request means the user profile was deleted. Deletion is one of the actions open to a platform that is ending EFS for a customer, alongside moving the customer's traffic and removing the eligibility mark. Check whether someone on your team was offboarding that customer. Your handler should read a 404 on this retrieval as a deleted profile. When the profile does come back, act on its `programs.efs` value, which can be newer than the event itself.